**Why deleting an Admin API key is missing from newer Java SDK versions**

An administrator looking for the delete operation on Admin API keys won't find it in Anthropic Java SDK 3.26.0 or later, because that endpoint was removed on 2026-12-21. It had been introduced a week before, in 3.22.0 on 2026-12-14, together with operations to read, update and list those keys. The 3.22.0 release also added filters by type and principal for the API key list, plus a field named `key_type`.